**Troubleshooting: failures after enabling `cma-egress` on Kubernetes**

These entries cover self-hosted Claude Managed Agents after the egress gateway, the `cma-egress` proxy between sandboxes and the internet, has been switched on.

**Older sandboxes cannot start their workers.** Any sandbox that predates the gateway has this problem, and the install therefore removes them all in an environment that has run sessions. Removal erases the `/workspace` files of every session for good, finished sessions among them, so copy out what you need beforehand.

```bash
kubectl -n cma scale deployment cma-dispatcher --replicas=0
kubectl -n cma delete sandboxwarmpools --all
kubectl -n cma delete sandboxclaims --all
kubectl -n cma delete sandboxes --all   # GKE only
```

Keep running `kubectl -n cma get sandboxes,pods,pvc` until the result is empty.

**The dispatcher sits at zero replicas.** It comes back with the `helm upgrade` that enables the sandboxes' side. That step sets `egress.mode` to `gateway` in `cma-values.yaml` and adds a `gateway` block under `egress` with the names of the server's two Services. Find the names with `kubectl -n cma-server get svc`; a new install calls them `cma-server` and `cma-server-egress`.

**Sandboxes fail startup checks.** Look for node-level DNS, which must be off on sandbox nodes because reaching it causes that failure. Revisit the other cluster prerequisites as well: the `gateway` mode requirements on AKS, and leaving sandboxes out of your own policies that allow cluster DNS.

**Prometheus lost its metrics.** The server chart's new network policy shuts port 9464. Name Prometheus's namespace in `server.telemetry.prometheus.scraper.namespace` within `cma-server-values.yaml`, or, if `egressGateway.ownAPIPortPolicy` is `true`, admit the scraper in your own policies.

**Unexpected sources reach port 8400.** The same policy admits everyone on the API port, and policies add together, so your own limit no longer blocks anything.